Webhook routing and verification can break in ways that are not obvious when several modules end up on the same port by mistake. That risk explains why port strategy matters in multi-client apps, and in the sample patterns every module runs a receiver port of its own. The warning concerns Zoom Rivet and is made by the rivet-sdk skill of the Zoom plugin in anthropics/knowledge-work-plugins.